A startup founder wants one exact figure for next month's signups to put in a board update. The statistical-analysis skill in Anthropic's Data Analyst plugin tells Claude to always communicate uncertainty in a forecast by providing a range, not a point estimate. Its model sentence is "We expect 10K-12K signups next month based on the 3-month trend", and the sentence it rejects is "We will get exactly 11,234 signups next month". The skill also names the cases for escalating to a data scientist: non-linear trends, multiple seasonalities, external factors such as marketing spend or holidays, and forecasts whose accuracy matters for resource allocation. If the founder plans a large ad campaign next month, or intends to set hiring by the number, those conditions apply and the forecast should be escalated.